New eval tasks need a baseline row from the unchanged system ahead of any change, and they need the person's agreement before they join the set. So when Claude finds an uncovered chain or break, or a task that fails to grade the end, it drafts a task itself or has `/claude-api build-eval` extend the set, notes it in `PLAN.md`, and holds it for the check-in. The run follows approval. This sequence belongs to the baseline step of Anthropic's single-agent-loop-kit skill.